Ines runs the books for a small crypto treasury and likes the cleaner balance export that she shares with her board each quarter. Now the board wants the same figures as they stood at the end of last year, and she asks Claude whether her usual export can look back in time.

Her usual export is Asset Balances V2 in TRES Finance. The tres-report-advisor skill, part of the TRES Finance plugin for Claude Code, states that V2 does not support Time Capsule, the feature that reconstructs balances for a past date. For a historical lookup the skill names two other routes: Asset Balances with Time Capsule, which rebuilds the figures, or Asset Balances - Archives, which reads a stored commit snapshot. Ines has to switch to one of those two reports for her year-end numbers.